On Claude Fable 5.1, default effort often yields no thinking block at all when the turn is short. This matters for testing preserved thinking on the Claude API, the check that replayed thinking blocks still match the conversation before them. A test slice, meaning the captured conversations to be replayed, can hold no thinking anywhere if it consists of short exchanges with this model, and such a slice cannot show whether the application breaks earlier reasoning.